A coffee roaster's developer wants a weekly tally that separates actions Anthropic carries out from those run elsewhere. His script guesses from tool names and keeps producing a large "unsure" pile.

The roaster is on Claude Enterprise, which Inference hooks requires, so its AI security server gets tool call frames in which each `tool_use` block has `tool_info.type`. Two values sit on Anthropic's side. With `"platform"`, the Claude API runs the tool while serving the request. With `"application"`, Anthropic runs it as part of the application that made the request. `"third_party"` marks a tool on a server Anthropic knows of, and `"client"` is the catch-all for any other tool, usually one that the application calling Claude runs.

```python
def run_by_anthropic(block):
    return block["tool_info"]["type"] in ("platform", "application")
```

New `type` values might appear, so the Python tally needs a bucket for unrecognized ones, and the server still returns a verdict.